Work on MCP Server Cards, the pre-connection metadata format for Model Context Protocol servers, can proceed separately from the AI Catalog, a protocol-agnostic mechanism for identifying AI artifacts, on one condition: catalog entries must be able to identify cards that are hosted and maintained somewhere else. SEP-2127 (created 2026-01-21) left the canonical discovery path, and how cards relate to the catalog, to a discovery document in the extension's `experimental-ext-server-card` repository.